**SSH connections as an alternative to local sessions on Windows VDI**

Distributed SSH connections, combined with turning off local sessions, move Claude Desktop's Code tab sessions off Windows virtual desktops (VDI) and onto remote machines. The Code tab is Claude Code in the desktop app, and each conversation in it is a session. An administrator takes both steps: local sessions are switched off, and SSH connections are distributed to users.